**Token overhead of `browser_toolset_20260801`**

Declaring `browser_toolset_20260801`, the browser use tool's entry in the `tools` array of a Claude Messages API request, adds about 6,600 input tokens when the default members are used. The figure is about 6,670 on Claude Sonnet 5 and about 6,610 on the other supported models. Those tokens pay for two things: the member tool definitions and the tool use system prompt. Browser use otherwise follows standard tool use pricing.